The Azure Marketplace is the billing channel for Claude in Microsoft Foundry. Charges for Claude usage are expressed in Claude Consumption Units (CCUs). Metering of those units happens every hour, and the accumulated amount is invoiced once a month in arrears, meaning after the usage has occurred. The invoice is part of the customer's Azure bill, and costs are managed through the Azure subscription. The CCU price, conversion mechanics and per-model token rates are listed on the Claude in Microsoft Foundry pricing page.